**Shopping agent built-in presentation components (anthropics/commerce-agents)**

`shopping_agent/enrichment.py`, under `shopping-agent/core/shopping_agent/` in the anthropics/commerce-agents reference repo, defines the shopping agent's built-in presentation components. A presentation component is a tool: the model's arguments carry its judgment, such as which ids to show and in what order, while the server joins every fact from records that tools returned during the session. There are eight built-ins:

```text
present_products
present_comparison
present_plan
present_guide
present_order_status
checkout
present_suggestions
present_disclosure
```

The last one is conditional, registered only with `enable_disclosures`.